Marisol manages communications for a regional museum. Every time she asks Claude to draft a poster brief, she pastes in the same notes about fonts, colors and tone, and she wants a way to stop repeating herself.

Anthropic's Agent Skills, often called simply Skills, address this. A skill is a folder of instructions, scripts, and resources that Claude can load when needed. Using one makes Claude better at a specialized task, and Anthropic's examples include working with Excel and following an organization's brand guidelines.

Marisol may have met Skills already: before the launch, Claude apps used them to create files such as spreadsheets and presentations. The launch opened building to users. She can put her museum's guidelines into her own skill and use it across Claude apps, Claude Code, and the Claude API.